Opus and Sonnet support for skills in Claude Managed Agents (beta), the reusable files that give an agent domain expertise, covers eleven models. Seven are Opus: `claude-opus-5-6`, `claude-opus-5-5`, `claude-opus-5`, `claude-opus-4-8`, `claude-opus-4-7`, `claude-opus-4-6`, and `claude-opus-4-5-20251101`. Four are Sonnet: `claude-sonnet-5-6`, `claude-sonnet-5-5`, `claude-sonnet-5`, and `claude-sonnet-4-6`.